A short morning brief is how Anthropic's proactive agent starts a user's day, listing the items that matter most across the apps the user has connected. After that, the agent watches those apps as the day goes on and sends a message only if something calls for the user's attention. Anthropic describes this routine for Claude Duet, the app it designed around Claude Opus 5.5.